**We replaced the SDK with a generated client, and now fallback attempts seem to lose the request's thinking and speed settings. Where should I look?**

Inspect the JSON your client sends for each `fallbacks` entry. With the `server-side-fallback-2026-07-01` beta on the Claude API, `null` on an entry is an instruction: skip the request's value and use the fallback model's default. A library that writes unset fields as `null` therefore clears `thinking`, `speed`, effort, and task budget on every entry:

```json
{"model": "<fallback-model-id>", "thinking": null, "speed": null, "output_config": null}
```

What you want on the wire is:

```json
{"model": "<fallback-model-id>"}
```

The SDK never showed this behavior because it omits unset fields. Make the new client omit them too.